**Q: My MCP App needs to export three files from Claude. Should I fire three `app.downloadFile` calls in parallel?**

No. Put all three files in the `contents` array of one request, and Claude shows a single **Download files** dialog that lists them. If you do use separate requests, send one at a time and wait for each result before sending the next. When the same view (one rendered instance of your app's UI) sends a second request while the **Download file** dialog is open, one of the two requests ends with `isError: true`. Bundling has one catch: if Claude refuses one file because of a blocked extension, it refuses the whole request.